**Worked Example: Placing Two Setups on the Claude Cowork Ladder**

Anthropic's guide "Deploying Claude across your organization" sorts Claude Cowork adoption into Levels 0 through 4, a ladder on which each rung builds on the previous one and nobody is expected to jump straight to the top. This exercise classifies two setups that the guide describes.

**Setup A.** A morning briefing fires at 7:30am and pulls calendar, pipeline and overnight Slack into one page.

The briefing starts on a schedule and performs a daily workflow. That matches Level 3, where users bundle skills, build their own and schedule them to run on their own, returning analysis or running a daily workflow. A skill here is a markdown file that repeats a task consistently.

**Setup B.** Anthropic's Legal plugin handles intake triage, regulatory monitoring and exec updates, encoded once and shared with the whole team.

This setup serves an entire department, which places it at Level 4. At that level an organization creates a plugin for every department, and Sales, Legal, Finance and Marketing each run a curated, admin-provisioned bundle.

**Which product hosts them?** The model assigns Levels 1 through 4 of knowledge work to Claude Cowork, which covers both setups. Engineers follow the same progression in Code, and chat serves as Level 0 for everyone.

**Result.** Setup A is Level 3 because it is scheduled to run on its own. Setup B is Level 4 because it is a departmental plugin that the whole team shares.